A count of 17,727 leaves the machine as 18,000. Rounding of this kind, to two significant figures, applies to every usage count that reaches 100 or more, and it means a reported figure conveys approximate size rather than pinpointing one particular system. It is part of how the Code Modernization plugin for Claude Code, which modernizes legacy codebases, prepares the telemetry it sends.